**Decision guide: curl or a browser for state Medicaid policy**

The fraud-detection skill in the healthcare plugin of Anthropic's anthropics/healthcare repository keeps a checklist, `state-policy/STATES.md`, whose notes record how each state's Medicaid policy can be fetched. This guide sorts eight states by those notes. Here curl means the command-line download tool, and a 403 is an HTTP response refusing the request.

**Use curl, with no login, for Texas, Florida and Illinois.** Texas posts its provider manual, the TMPPM, on tmhp.com as monthly per-chapter PDFs. Florida's AHCA issues its 59G-4 coverage policies as about 80 per-service PDFs. Illinois HFS offers Chapter-200 per-specialty handbook PDFs, labeled A-200 to T-200, although HCBS (home and community-based services) waivers are not on that index.

**Expect 403 errors from curl in New York and California.** New York's guidance on health.ny.gov comes to about 60 PDFs and roughly 2,500 pages. California's Medi-Cal manuals span 26 communities, with per-section PDFs at `/file/manual?fn=<slug>.pdf`, and pharmacy is carved out to Medi-Cal Rx.

**Use a browser for Georgia, Colorado and Minnesota.** The checklist gives a different reason for each:

- Georgia's GAMMIS portal has no static URLs. About 70 Part II manuals sit behind a category select and per-row `__doPostBack` downloads.
- Colorado's HCPF billing manuals are HTML pages under about 40 slugs, not PDFs, and curl meets 403 errors across the whole site.
- Minnesota's MHCP Provider Manual is HTML-only, with about 55 sections and no PDFs, and a Radware bot manager blocks curl.